**Q: I think I've been targeted by an Anthropic stock scam. Who do I go to?**

Consider contacting your local law enforcement or your securities regulator. If you are in the United States, you can report suspected fraud to the Securities and Exchange Commission (SEC), and you can review investor alerts on Investor.gov. Before making any investment decision, consult a qualified financial advisor or attorney. Anthropic also accepts emails about people claiming to sell its stock or marketing access to its equity, at an inbox listed in its Help Center article on unauthorized stock sales that is monitored only for stock inquiries. Anthropic's guidance on this subject is general information and does not constitute legal or financial advice.